Marisol runs a small bakery and uses Claude for supplier emails, a new catering menu and social media posts. She keeps pasting the same background paragraph into every chat and wonders whether Claude can remember how she works.

Claude has three personalization features, and each one covers a different need. Instructions for Claude are account-wide, so general guidance written there reaches every conversation she has. Project instructions are limited to a single project, which suits the catering menu work. Skills add behaviors or capabilities to conversations, such as a particular tone for her posts.

Marisol can sort her pasted paragraph into these three places according to how far each piece of guidance should reach and whether it is about context or about how Claude writes.